**Two ways to clear a stuck deferred tool call in Claude Code**

A session can be blocked by a call that a `PreToolUse` hook deferred when the call's tool is missing on resume, for instance because its MCP server is disconnected. To have the call run, restore the tool and resume the session once more. To abandon the call, send a prompt with the resume and turn on the drop setting: Claude gets an error in place of the tool's result, replies to the prompt, and later resumes find nothing pending. The drop setting is the environment variable `CLAUDE_CODE_DROP_UNAVAILABLE_DEFERRED_TOOL` with the value `1`.